# How to Rename a Federation Rule and Confirm the Change

These steps use the Claude API's beta Update Federation Rule endpoint. A federation rule binds an external OIDC identity to Anthropic and mints OAuth access tokens.

**1. Get a token.** Run `ant auth login --scope org:admin`, or use a workload identity federation rule that gives an `org:admin` OAuth token. An Admin API key does not work here.

**2. Send only the new name.** The name is a slug of lowercase letters, digits and hyphens, unique within the organization. A duplicate returns 409.

```bash
curl https://api.anthropic.com/v1/organizations/federation_rules/$FEDERATION_RULE_ID \
    -H 'Content-Type: application/json' \
    -H 'anthropic-version: 2026-10-21' \
    -H "Authorization: Bearer $OAUTH_ACCESS_TOKEN" \
    -d '{"name": "prod-deploy-pipeline"}'
```

On a well-known shared issuer (GitHub Actions, GitLab, Buildkite, Terraform Cloud, Google), even a rename must include a conforming `match` if the stored match does not yet constrain tenant identity.

**3. Check the status.** Success is HTTP 200, and the body is the rule as a `BetaFederationRule` object with `"type": "federation_rule"`.

**4. Read the settings back.** The body shows `name`, `description`, `oauth_scope`, the number `token_lifetime_seconds`, and `attributes`, a map of names to strings. Do not copy a filled `attributes` map into a later request: the field is not yet supported, and any non-empty value gets a 400.

**5. Read the history fields.** Three timestamps, `created_at`, `updated_at` and `archived_at`, look like `2024-10-30T23:58:27.427722Z`. Each has an actor field beside it: `created_by_actor_id`, `updated_by_actor_id` and `archived_by_actor_id`. Archived rules cannot be updated; the call returns 400, and a new rule must be created instead.